**Q: I gave my Claude agent a `get_all_policies()` tool so it never lacks data. Now the context fills up fast. How should I have designed it?**

Replace the dump with a narrow accessor. A custom tool like `get_policy(claim_id)` returns the policy for one claim, while `get_all_policies()` pushes everything into Claude's context window. Where a tool can return many results, add scoping parameters such as `limit`, `fields` and `date_range`. These let the model trim the results before they ever reach context. The saving grows in a multi-turn agent on the Claude API, because intermediate tokens that are left alone accumulate in the input of every later turn.